The tunnel client error `invalid credential` doesn't name its cause, so work through the five possibilities for your MCP tunnel in Claude Enterprise:

1. The connect token was issued for another tunnel.
2. The install's tunnel ID differs from the one on the tunnel's page in claude.ai.
3. The tunnel has been archived.
4. The tunnel is a research preview tunnel for chart 2 or earlier, marked "This is a beta tunnel".
5. Your plan or compliance configuration rules out tunnels.

Each cause has its own fix, so identify the one that applies first.